Spara agents are the AI agents that go-to-market teams put to work through Spara, a platform with a plugin in the Claude Marketplace. According to Spara's listing there, the agents talk directly to buyers, and they do so across four channels: chat, phone, email, and text. The listing presents this buyer contact as part of the agents' work across the full sales cycle.